**curl request for List User Profiles on the Claude API**

List User Profiles is called on the Claude API at `https://api.anthropic.com/v1/user_profiles`. The curl command below sends the version header `anthropic-version: 2026-10-21` and passes the API key, read from the `ANTHROPIC_API_KEY` environment variable, as a bearer token in the `Authorization` header. It returns the first page of the organization's user profiles.

```bash
curl https://api.anthropic.com/v1/user_profiles \
    -H 'anthropic-version: 2026-10-21' \
    -H "Authorization: Bearer $ANTHROPIC_API_KEY"
```